Older tool-use events in Claude Managed Agents may not say which permission policy applied to a call, yet the policy can still be worked out from the recorded outcome. An outcome of `"ask"` in `evaluated_permission` corresponds to `always_ask`, while `"allow"` corresponds to `always_allow`. This mapping is for events that predate the `evaluation` field and so were stored without that object.